Stopping one script on the primary thread while the rest keep running depends on the agent's cooperation in Claude Managed Agents sessions with async tools, a beta feature. The agent is able to list that thread's open scripts and end a single one, after which the server closes the calls that the script had open. The client requests this in a `user.message`. Because the agent might not follow through, the event for a script that has to end is `user.interrupt`.